**Pre-launch checklist for Dreams: access, headers, retention?**

Dreams, the Claude Managed Agents feature that reorganizes a memory store using past sessions, are in research preview on the Claude API. Three items belong on the list.

- **Access:** you have to request it at https://claude.com/form/claude-managed-agents.
- **Beta headers:** there are two, `managed-agents-2026-04-01` and `dreaming-2026-04-21`.
- **Retention:** Dreams are not eligible for zero data retention (ZDR). The one exception is self-hosted Managed Agents under Legacy ZDR.

On the retention point, note that sessions are stateful resources, so their transcripts persist until you delete them. That is worth remembering for the session that runs the dream's pipeline too, since it is archived, not deleted, when the dream reaches a terminal state.